**Q: When code in Claude's sandbox runs too long, I always get an API error code back, right?**

Not always. Claude's code execution tool has two timeouts, and only one of them surfaces as an error code.

The first applies to one Python cell in programmatic tool calling, the mode where sandbox code calls your request's other tools. Such a cell has a 90-second wall-clock limit. If it goes over, you receive an ordinary code execution result whose `return_code` is non-zero and whose output carries a `detection_timeout` status message.

The second applies to an entire tool call. When that exceeds the maximum execution time, the API returns the `execution_time_exceeded` error code. Code that watches only for this error code will miss the per-cell case.